A platform engineer at a game studio set the idle-session retention keys in Claude Desktop on third-party (3P) to `3650`, the longest period, to keep a lead developer's Code sessions. Months later, older checkpoints and some large tool outputs from those sessions were missing.

The cause is Claude Code's own cleanup, which continues whatever the desktop app's retention keys say. It deletes some of Claude Code's older files, such as checkpoints and large tool outputs. If Claude Code managed settings set `cleanupPeriodDays`, the cleanup also deletes Code session conversations older than that number of days. Other Claude Code settings can give those conversations an age limit too, such as `desktopSessionCleanupPeriodDays` in user or managed settings.

To keep the developer's conversations, checkpoints, and large tool outputs, the engineer sets `cleanupPeriodDays` to `36500` in Claude Code managed settings, deployed together with the `parentSettingsBehavior` and `forceLoginOrgUUID` changes where those apply.